**Comparison: the stated purpose of "What If the Theorist Built This" and the description of its skill**

Lex from SigmaStudioz made a plugin called "What If the Theorist Built This", which appears in the Claude plugin marketplace on claude.com. Its listing describes it twice: once in a summary of the plugin's purpose, and once in the description of its only skill, `what-if-the-theorist-built-this`. The two wordings overlap, and each has something that the other lacks.

| Topic | Plugin summary | Skill description |
|---|---|---|
| Finding a rule | "Find the rule behind a family of results" | "Find the one rule behind a family of related results" |
| Prediction | "predict the next case before building" | "predict the new case from it before anything is built" |
| Choosing where to act | "pick where the rule says success is possible" | Not among the listed steps |
| Testing | Not mentioned | "aim the cheapest test at the rule" |
| Review | Not mentioned | "give a plain-verdict review when asked" |

On the first two topics the wordings agree. Both ask for a rule behind a family of results, and both place the prediction ahead of any building. The skill's description is the more specific of the two, because it speaks of one rule and of related results, and it says that the prediction comes from the rule.

The remaining topics differ. The summary ends by having the rule indicate where success is possible. The skill's description goes on to tell Claude to point the cheapest test at the rule, and it adds a review with a plain verdict, which Claude gives when someone asks for it.